Scheduled deployments in Claude Managed Agents have six lifecycle webhooks (beta): `deployment.created`, `deployment.updated`, `deployment.paused`, `deployment.unpaused`, `deployment.archived` and `deployment.deleted`. A changed schedule is one trigger for `deployment.updated`, and `deployment.unpaused` means the schedule resumes. `deployment.paused` fires on request, or automatically when a scheduled run fails with an unrecoverable error such as an archived subagent or archived environment. Recoverable failures, rate limits included, do not pause the deployment.